Three things can trip up a Claude API application that relies on cached prompts. The cache can be invalidated, the timing of concurrent requests matters, and an attempt to warm the cache ahead of time can run into something that gets rejected. That last technique is called pre-warming. The prompt caching page, `https://platform.claude.com/docs/en/build-with-claude/prompt-caching.md`, explains what pre-warming rejects, what invalidates the cache and how concurrent-request timing works.